**Briefing: the ADITUS Evo connector for Claude**

ADITUS Evo is an MCP connector with a listing in the Claude marketplace at claude.com/marketplace/plugins/aditus-evo, where an "Add to Claude" link is offered. Its job is to link AI assistants with the ADITUS Evo platform, an event platform, so that a user can work with that platform by writing in ordinary language.

*What it reaches.* The connector opens five areas of the platform to natural-language requests:

- event operations
- attendee analytics
- ticketing
- access control
- real-time business intelligence

*What the listing claims.* In the words of its marketplace page, ADITUS Evo "transforms complex event data into actionable insights" and is "Designed for speed, precision, and scalability." The page also says that users can explore data, automate workflows and make informed decisions through simple conversational interactions. These statements are the listing's own description of the product.

*How it reads data.* The listing names the connector's tools, meaning the individual operations that it exposes to an assistant. Five of the listed tools begin with `get_` and retrieve information. Three concern article groups: `get_article_groups`, `get_article_groups_by_id` and `get_article_groups_by_id_article_layout`. The other two concern access classifications: `get_access_classifications_by_id_article_assignments` and `get_access_classifications_by_id_timeslots`. Going by the names, the first tool covers article groups in general, while the four that contain `by_id` address one record through its identifier and, in three cases, go on to a related item such as its article layout, its article assignments or its timeslots.